"Voodoo constants" (Ousterhout's law) are configuration values with no justification, and scripts bundled in an Agent Skill should avoid them. If the author does not know the right value, Claude cannot be expected to determine it. Each parameter should be justified and documented, as in this self-documenting Python example:

```python
# HTTP requests typically complete within 30 seconds
# Longer timeout accounts for slow connections
REQUEST_TIMEOUT = 30

# Three retries balances reliability versus speed
# Most intermittent failures resolve by the second retry
MAX_RETRIES = 3
```